Templates, scripts and reference examples can travel together with a custom Claude Code skill by sitting in its directory under `.claude/skills/`. A template to apply might be `template.yaml`, a script to run might be `validate.sh` inside a `scripts/` folder, and reference examples go in `examples/`. In the layout shown by the claude-automation-recommender skills reference (claude-code-setup plugin), the file marked as required is the one with the main instructions, `SKILL.md`.